**Q: I thought scheduled stuff in Claude Tag had to post into a channel. Can I get something recurring that only I receive?**

You can. Claude Tag calls scheduled work a routine, and a routine you set up in a direct message (DM) with Claude posts to you alone. A morning brief is a typical example: Claude watches the channels you follow and delivers a summary to your DM on the schedule you asked for. To create one, send Claude a single message in the DM that says when it should run, what it should watch, and what it should bring back. Your DM isn't visible to any channel, so the brief doesn't reach the team's channels.